When a Zoom Windows SDK build stops with "C3646: 'GetAudioJoinType': unknown override specifier" and "C2059: syntax error: ')'" upon including `meeting_participants_ctrl_interface.h`, one documented cause is an undefined enum. Line 139 of that participants header refers to a type whose definition lives in `meeting_audio_interface.h`, a file the participants header never includes. "Common Build Errors and Solutions", the Windows troubleshooting guide in the Zoom plugin for Claude, identifies the missing enum as `AudioType`.